**Can I rerun last year's benchmark on Claude Sonnet 3.7?**

*Hi all! I published some eval numbers using `claude-3-7-sonnet-20250219` through the Claude API, and a reader asked me to rerun them with more samples. Any chance the model is still callable?*

Not on the Claude API, where Claude Sonnet 3.7 was retired on February 19, 2026. Its deprecation dates from October 28, 2025, when Anthropic notified developers of the upcoming retirement. Retired means no longer available for use, so requests that name this ID fail. The recommended replacement is `claude-sonnet-5-5`. You can run your eval on that model, but label the new numbers with its ID, since they measure a different model than your published results do.